A commerce company weighing an AI provider may ask whether that provider wants to own its catalog, its supply chain, or the last mile, or to place ads in its agents. Anthropic's stated answer is that it has no interest in owning those three things, and that agents a company builds carry no advertising or paid placement of Claude. Claude serves as the intelligence layer and is neither storefront nor checkout, according to the Claude for commerce page on claude.com.